**Configuring an agent hook**

The agent hook in Claude Code, an experimental handler that spawns a subagent with tools, is configured by setting `type` to `"agent"`. Inside the prompt text, `$ARGUMENTS` is a placeholder for the hook input JSON. Its fields match those of prompt hooks, with two differences: agent hooks have their own default timeout, and they have no `continueOnBlock` field.

```json
{
  "type": "agent",
  "prompt": "Verify that all unit tests pass. Run `npm test` and check the results. $ARGUMENTS",
  "timeout": 120
}
```